Between appointments, a physiotherapist named Jonas gets a text message that appears to come from his AI agent. It says a task is stuck and gives a link where he should enter his password. Should he tap it?

He should not. Jonas uses Claude Duet, Anthropic's agent that works for a user even while they are away, and its sign-in form for passwords appears only inside the Claude app, during a sign-in the user asked for. It never arrives as a link, a text message, an email, or a website other than claude.ai.

Anthropic limits the form this way because anything that asks for a password can be imitated. Its warning is direct: "If something that looks like Claude Duet asks for your password anywhere else, it's not legitimate."